Whichever output path a lesson package takes, its documents are made from a single baseline that settles the content of each document while leaving page appearance open. Anthropic's `k12-lesson-plan-creation` skill sets the order for producing that baseline: Claude reads `references/output.md` first, reads `references/lesson-json.md` second, and then writes exactly one complete file. The file is named `lesson.json`.